Several end customers running into trouble at the same moment, while everyone else carries on normally, matches how storage is shared. A platform's Google Cloud project doesn't give each end customer separate storage: for every region, they all depend on the project's common bucket and key. Under Enterprise Frontier Safeguards (EFS), in beta on Claude Models on Google Cloud (Google managed), losing one of those resources reaches exactly the end customers who use it and nobody else.